Security posture responses from Claude Platform's Compliance API follow two format rules. The first concerns presence: no field is ever omitted, and one that has no value is sent as `null`, as in `"attestation": null`. The second concerns times. A timestamp like `"2027-02-09T09:00:02.417305Z"` carries six fractional digits, while another may carry none at all. Because of that variation, code should parse timestamps and compare them as times instead of comparing the raw strings.